**Auto-update for a marketplace in Claude Code**

Auto-update, when turned on for a plugin marketplace, makes Claude Code refresh that marketplace and update the plugins installed from it. This is how updates reach developers' machines for a plugin that a Team or Enterprise organization rolled out through Claude Code managed settings, where `extraKnownMarketplaces` registers the marketplace and `enabledPlugins` installs plugins from it. The organization pushes to the plugin's repository, and auto-update brings the change to the machines.